**Q: We installed a Claude Code plugin called `my-plugin` that ships an MCP server named `database-tools`. I assumed `mcp__database-tools__*` was the right permission rule. Is it?**

No. When a plugin provides the MCP server, the server part of a Claude Code permission rule takes the plugin-scoped form, which includes the plugin's name as well as the server's. The general principle is that `<server>` in `mcp__<server>__*` must be written as it appears in the server's tool names.

For the `database-tools` server inside `my-plugin`, the rule that matches all of its tools is `mcp__plugin_my-plugin_database-tools__*`. As an allow rule in settings, it looks like this:

```json
{
  "permissions": {
    "allow": ["mcp__plugin_my-plugin_database-tools__*"]
  }
}
```